**One team, two agents, different prompting needs**

A team might run a research agent and a coding agent on the Claude API, each a lower-cost executor model able to ask a stronger model for guidance. The research agent usually needs no added instructions, since the default wording already encourages a consultation early in complex work and at points of difficulty. The coding agent tends to consult too rarely until its system prompt steers it. That default wording is the built-in description of the beta advisor tool, type `advisor_20260301`.